To make verification an explicit step, an AI-drafted brief can label each open question where it appears in the text. An unconfirmed fact gets `[VERIFY: ...]` until someone checks it against the record, a legal proposition not yet confirmed against current authority gets `[UNCERTAIN: ...]`, and a believed fact or rule still lacking a pinned citation gets `[CITE NEEDED: ...]`. While any of these remain unresolved, the draft does not count as final. This "marker discipline" comes from the brief-section-drafter skill in Anthropic's claude-for-legal litigation-legal plugin, which asks Claude to apply the markers liberally.